**Reference card: before, run, after for an MCP tunnel in a cluster**

Each of these three repairs to a Claude Enterprise MCP tunnel has a step on either side of the main action. Commands assume the install name `mcp-tunnel`, so substitute your own if it differs. Research preview tunnels need release 3.0.0 or later.

**Renew the server certificate now (Helm)**

*Before:* Confirm that the setup component issues the certificate, since these commands are for that case.

*Run:* Create a one-off Job from the `mcp-tunnel-cert-renew` CronJob, wait for it, read its log and remove it.

```bash
kubectl -n mcp-tunnel create job renew-now --from=cronjob/mcp-tunnel-cert-renew
kubectl -n mcp-tunnel wait --for=condition=complete job/renew-now --timeout=120s
kubectl -n mcp-tunnel logs job/renew-now
kubectl -n mcp-tunnel delete job renew-now
```

*After:* Delete any pod that remains in `Init`. It restarts and picks up the new certificate.

**Clear an Argo CD sync that failed at setup**

*Before:* Read `kubectl -n mcp-tunnel logs job/mcp-tunnel-setup` and fix the error it reports. The log disappears with the Job.

*Run:* Delete the setup Job and the other objects that the sync left.

```bash
kubectl delete job,sa,role,rolebinding,netpol -n mcp-tunnel \
  --field-selector metadata.name=mcp-tunnel-setup
```

*After:* Start a new sync.

**Free a slot on a full tunnel (Helm)**

*Before:* Find `relay reports this tunnel at capacity` in the tunnel client's log.

*Run:* Stop a tunnel client that you can do without. Lowering `gateway.replicaCount` and applying the change is one way to do so.

*After:* Keep the tunnel below its maximum. An install that must operate right at the limit needs a different rollout strategy.